**Shelve or erase: which keeps the ending?**

The librarian of a community choir wants a history page showing how each sheet-music cataloging job ended, including abandoned ones. The developer has to decide whether "abandon" should archive or delete the session.

Each job is a workflow run in Claude Managed Agents (beta): an agent-written program running many agents in phases. With a run open, either request might return 400. When they succeed, they leave different records.

- **Archive:** every open run ends with `{"type": "stopped"}`. The run's `workflow_run.status_ended`, and the `workflow_run.phase_ended` of any phase still open, don't arrive on the stream. Listing the session's events returns them.
- **Delete:** no `workflow_run` event reports that the runs ended.

For the history page, archiving fits. The app archives the session, then lists its events to record each ending, because a stream listener would keep waiting for events that never come.